**A colleague told me that Claude's Ultra plan has no five-hour limit for anyone who pays for it. Is that accurate?**

Not quite, because it depends on whether the account is verified. Anthropic's October 30, 2026 changelog entry, which renamed Max 20x to Ultra, says the plan has no five-hour limit for verified accounts. An account that isn't verified yet gets a temporary limit. Verification doesn't make Ultra unlimited either: the plan's usage is set at 10 times the Pro plan's usage every week, and Anthropic states that additional usage limits may apply.